**Q: I added one `Cd` allow rule in Claude Code, hoping to make moving to my code folder smoother. Now `/cd` refuses to go anywhere else. Did I break something?**

Nothing is broken. Adding any `Cd` allow rule switches the `/cd` command to allowlist mode. From then on, the resolved target directory has to match one of your allow rules, or `/cd` refuses. With only this rule, for example, directories outside `~/code` are rejected:

```json
{
  "permissions": {
    "allow": ["Cd(~/code/**)"]
  }
}
```

Add allow rules for the other directories you need, or remove your `Cd` rules. With no `Cd` rules configured, `/cd` keeps its default behavior and prompts you to trust an unfamiliar directory.